Describing a fixed-token credential for an MCP server in the Anthropic Terraform provider involves up to three values: the server's address, the token itself and a version number that signals token changes. They are written as `mcp_server_url`, `token_wo` and `token_wo_version`, each of them optional. Their home is the `static_bearer` block, nested under `auth` in the `anthropic_beta_vault_credential` resource, which stores a credential in a vault.